A single green-or-red light per customer is all that the internal dashboard of a payroll chatbot vendor shows, and support staff keep asking what red means. The vendor runs on Claude and offers Enterprise Frontier Safeguards (EFS), a program for which Anthropic approves customers and can withdraw that approval.

The status information for EFS customers has three parts, and the dashboard can model each one:

- **Status values**, such as `rejected` in `programs.efs.status` on the customer's user profile, which calls for moving that customer's traffic off EFS.
- **Features**, any of which can read `inactive`.
- **The change event**, `user_profile.program_status_updated`, which signals that a status might have changed.

The event arrives through organization webhooks, which are available only on Claude Platform. It doesn't report every change, so the vendor still retrieves each user profile on a schedule.